Thinking has universal model coverage on Claude Platform: every Claude model can reason through a problem before it answers. Its configuration is not universal. Each model has its own default and its own set of accepted values for the Messages API `thinking` field. The `"disabled"` type shows the difference, because `thinking: {"type": "disabled"}` turns thinking off only on the models that accept it, and another model may not.